For an agent that should run by itself at recurring times, a Managed Agents deployment can be given a cron timetable at creation. Two pieces are mandatory in that case: the cron `expression`, and a `timezone` that is a valid IANA identifier, "UTC" and "America/Los_Angeles" being examples. Sending the expression alone is not sufficient. Both sit in an object with `type: "cron"`, which the beta Claude API accepts as the optional `schedule` parameter of `POST /v1/deployments`.

```json
"schedule": {"type": "cron", "expression": "0 9 * * 1-5", "timezone": "UTC"}
```